When joining a session goes wrong in the Zoom Video SDK for Linux, the partner-built Zoom plugin's Linux guide offers three codes to check against. A session that requires a password corresponds to 3008, whose name is Session_Need_Password. Supplying the wrong password corresponds to 3009, called Session_Password_Wrong. The description "Failed to join" belongs to 3001, which carries the name Session_Join_Failed.